Richpanel AI is a listing in the Claude marketplace on claude.com. It offers a Claude connector for Richpanel, a customer support helpdesk, and its one-line summary reads: "Run your Richpanel helpdesk and AI support agent from Claude." Users add the connector to Claude and can then work with both parts of Richpanel, the helpdesk and the AI support agent, from inside Claude.